An agent that calls tools many times in one conversation may draw close to token limits while its earlier tool calls and results are still in context. As of September 29, 2025, the Claude API could clear those older calls and results automatically as the limits approached. This was the capability in the initial release of context editing, which Anthropic launched in beta on that date.